**Q: I'm new to Claude Code and still working out what belongs in a CLAUDE.md file. Someone told me the examples in anthropics/claude-code-playground come with explanations and aren't just raw files. Is that right?**

That's right. In the `claude-code/claude-md/` directory of anthropics/claude-code-playground, which gathers real `CLAUDE.md` files used by people on the team, every file is accompanied by commentary. The commentary covers three things: what the project is, which instructions earn their place, and which instructions were removed and why. You therefore get the project context, the instructions that were kept, and the reasons others were cut. The repository notes that its Claude Code setups are personal ones shared as-is, not recommendations, so read each commentary as an account of one setup.